One loop, rather than one loop per person, is enough to capture chat activity across a whole Claude Enterprise organization. Fresh chats, conversations that gained messages and chats removed in claude.ai all turn up for every user the Compliance Access Key covers. The Compliance API request that does this drops the user filter and sorts by update time, here limited to changes since June 1, 2025:

```bash
--data-urlencode "order_by=updated_at" \
--data-urlencode "updated_at.gte=2025-06-01T00:00:00Z"
```

Sent to `GET /v1/compliance/apps/chats` (List chats) without `user_ids[]`, these parameters form the recommended export pattern.